**The doc skill in Anthropic's Engineering plugin is just for READMEs, right?**

No, the README is one of five document types. The `documentation` skill, part of the Engineering plugin in the anthropics/knowledge-work-plugins repository on GitHub, covers the README, API documentation, the runbook, the architecture doc and the onboarding guide. Each type gets its own short list of contents in the skill. For a runbook, which is an operational step-by-step procedure, the list includes rollback steps and an escalation path, while an architecture doc is expected to record key decisions and trade-offs.